Before a client can attribute status, error and phase events to the right dynamic workflow run in Claude Managed Agents (beta), it needs a record for that run. Everything required to open the record comes in one event on the primary thread's stream: an ID with the `wrun_` prefix in `workflow_run_id`, a `name`, a `description`, and the declared `phases`. That event is `workflow_run.created`. The client can leave the record's state blank for the moment, since a status event comes afterward to fill it in.